The workspace is the boundary of a Claude API request. Each request runs in one workspace, never several, and can reach only the resources held there. Organization-level requests, such as Admin API calls, are the exception. Which workspace applies follows from the type and scope of the key. Those key types play no part on Claude Models on Google Cloud (Anthropic managed) or Claude Platform on AWS, where the request names its workspace directly.